**Q: Writing an `ON_WORK_HOOK` program for the claude-quickstarts OpenShell demo. What do `admit`, `policy` and `start` expect from me?**

The host script `on-work.sh` calls the program named in `ON_WORK_HOOK` so that it can decide each session's NVIDIA OpenShell sandbox policy.

- `admit` runs before anything is created, with the session token on stdin so you can read the session. Exit non-zero to refuse the session. You can print extra sandbox labels, one `key=value` per line, and later calls receive them in `ON_WORK_LABELS`.
- `policy <file>` runs when the session needs a new sandbox, in place of filling in `policy.yaml`. Write the policy to `<file>`. A non-zero exit means no sandbox is created.
- `start` runs just before the worker starts, and a non-zero exit refuses the session.

A fourth call, `verify <file>`, checks the policy the gateway reports.